Is there a dedicated feed for grader activity in Claude Managed Agents (beta)? No. Evaluation of an outcome (a rubric-scored task) is reported in the same place as the usual `agent.*` and `session.*` events, and a client separates the grading events by type. This Python filter works on events as parsed JSON dicts:

```python
GRADING_TYPES = {
    "span.outcome_evaluation_start",
    "span.outcome_evaluation_ongoing",
    "span.outcome_evaluation_end",
}

def grading_events(events):
    return [e for e in events if e["type"] in GRADING_TYPES]
```

Those three types arrive on the standard event stream, read through `sessions.events.stream` or `sessions.events.list`.